**Q: Math-olympiad verifier patterns: do any of them have a set trigger?**

Three are singled out at the top of verifier_patterns.md, a reference file in the math-olympiad plugin from Anthropic's claude-plugins-official repository. The instruction reads: "Run #18 and #19 after any positive finding. Run #40 on any proof that feels too short."

Pattern 18, "Tautological reduction", checks whether a chain of reductions has gone in a circle back to the starting conjecture. Pattern 19, "Derived obstruction vs base obstruction", checks whether an obstruction holds for the original object or only for something a reduction produced. Pattern 40, "One-line-proof-too-clean", extracts the proof's key step as a fully general lemma and tries a 2×2 counterexample on it.